Four top-level fields make up the opening request of this Claude Messages API tool loop: `model`, `max_tokens`, `tools` and `messages`. The `tools` array defines the tool that Claude may call, and the `messages` array carries the user's question. Here the model is `claude-opus-5-6` and `max_tokens` is `4096`.

```json
{
  "model": "claude-opus-5-6",
  "max_tokens": 4096,
  "tools": [
    {
      "name": "get_weather",
      "description": "Get the weather forecast for a city.",
      "input_schema": {
        "type": "object",
        "properties": { "city": { "type": "string" } },
        "required": ["city"]
      }
    }
  ],
  "messages": [{ "role": "user", "content": "What should I pack for Lands End today?" }]
}
```